Jonas is the only developer at a small translation agency, and the agency calls Anthropic directly without going through a cloud provider. He has one leftover key configuration to remove and would rather paste a single command into his terminal than write a program for it.

Delete External Key, a beta organization endpoint of the Claude API, does this from curl. With the config's ID in `EXTERNAL_KEY_ID` and his API key in `ANTHROPIC_API_KEY`, he runs:

```bash
curl https://api.anthropic.com/v1/organizations/external_keys/$EXTERNAL_KEY_ID \
    -X DELETE \
    -H 'anthropic-version: 2026-10-21' \
    -H "Authorization: Bearer $ANTHROPIC_API_KEY"
```

The host is `api.anthropic.com`, the method is `DELETE`, and the API key travels as a bearer token in the `Authorization` header. On success Jonas sees HTTP 200 and a body whose `type` is `"external_key_deleted"`. If any workspace still references the external key config, the request is rejected.